Before a planning meeting, a chief revenue officer asks her analyst to summarize what a vendor says its product will do for sales results. The analyst opens the Outreach plugin page in the Claude marketplace and finds the claim stated directly. The listing says that Outreach works by "embedding agentic AI across every revenue workflow," and it attributes three results to that approach. The first is increased sales productivity. The second is a boost to pipeline. The third is that leaders get "the visibility and predictability they need to grow revenue at scale." The analyst records all three in the summary and labels them as claims made in Outreach's listing, together with the stated cause, agentic AI embedded in every revenue workflow.